An application on the Anthropic managed version of Claude Models on Google Cloud can ask for a conversation summary whenever it chooses, provided it uses a supported model: Claude Opus 5.6, 5.5, 5, 4.8, 4.7 or 4.6; Claude Sonnet 5.6, 5.5, 5 or 4.6; Claude Haiku 5.5; Claude Fable 5.2, 5.1 or 5; or Claude Mythos 5.2, 5.1 or 5. The summary is requested through the Messages API with the `compaction` parameter. The feature is named on-demand compaction and has beta status there.